Having signed in with the `ant` CLI, a developer prototyping a wine-label reader wants to try the Claude Messages API from cURL. She holds no API key and wonders what to put in the header.

The access token from her CLI sign-in works. `ant auth print-credentials --access-token` prints it, and it goes in an `Authorization: Bearer` header beside the content type and API version:

```bash
curl https://api.anthropic.com/v1/messages \
  -H "content-type: application/json" \
  -H "Authorization: Bearer $(ant auth print-credentials --access-token)" \
  -H "anthropic-version: 2026-10-21" \
  -d '{
    "model": "claude-opus-5-6",
    "max_tokens": 1024,
    "messages": [{"role": "user", "content": "Which grape is named here: Rioja Tempranillo 2019?"}]
  }'
```

The credential changes when the call moves into a workload such as a CI job, which uses a token from Workload Identity Federation instead. Anyone with a Developer API key can send that key in place of the token.